One policy owner at a company has told the regulatory team that she rarely checks Slack and would rather hear about assigned work in their weekly meeting. The team's analyst wants to stop direct messages to her without changing anything for other owners.

In the gap-surfacer skill of the regulatory-legal plugin in Anthropic's claude-for-legal repository, owner notifications are on by default. An owner is opted out by leaving the `owner_slack` field empty. That field in `gap-tracker.yaml` normally holds the owner's Slack user ID or handle. For her gaps, the analyst keeps her name in `owner` and blanks the Slack field:

```yaml
owner: "[name from policy index]"
owner_slack: ""
```

Owners whose `owner_slack` is filled in stay opted in, and each message to them still waits for the user's explicit confirmation.